# Tool search fields and 401 errors behind an LLM gateway

Tool search adds fields to Claude Code's requests by default: `defer_loading` tool fields and `tool_reference` blocks, along with the `anthropic-beta` header that enables them. If every request through an LLM gateway fails with a `401` once the gateway has the credential it expects, check that both the gateway and its upstream accept these fields. Before Claude Code v2.1.304, tool search was off behind a gateway unless it was turned on with `ENABLE_TOOL_SEARCH`.